**How to log Claude API calls so that failures can be traced**

Three response headers from the Claude API belong in every log line, together with the status code and the size of the request body.

1. Record `request-id`. It identifies the request uniquely and globally, with values such as `req_018EeWyXxfu5pfWkrYcMdjWG`. Support needs it when you ask about one specific request. On Claude Platform on AWS, also record `x-amzn-requestid`, the AWS request ID that arrives next to the standard `request-id`.
2. Record `anthropic-organization-id`. It names the organization that owns the credential used for the request.
3. Record `anthropic-workspace-id`. It names the workspace that the credential resolved to, for example `wrkspc_01AbCdEfGhJkLmNpQrStUvWx`. The header is sent even when that workspace is the organization's default one, so a missing value should not be used as the test for "default workspace".
4. Record the endpoint and the body size. The first-party Claude API answers an oversized request with a 413 `request_too_large` error, and the threshold depends on the endpoint:

| Endpoint | Largest request |
| --- | --- |
| Sessions, Agents, Environments (beta) | 32 MB |
| Messages, Token Counting | 128 MB |
| Message Batches API | 256 MB |
| Files API | 500 MB |

With these fields, one log line answers several questions. A 413 on `POST /v1/sessions` with a 40 MB body is explained by the 32 MB cap, whereas a body of that size would be within bounds on `POST /v1/messages`. The two ID headers show which organization and workspace the call ran under.